# Troubleshooting: an MCP Working Group vote misses quorum

**Applies to:** Model Context Protocol (MCP) Working Groups governed by SEP-2149, a Final process proposal created on 2025-01-15 and preserved as accepted, without subsequent changes.

**Symptom.** A formal vote was held, either because a WG Member (a sustained contributor to the group) blocked a proposal during lazy consensus or because a Lead or at least three WG Members requested one. Too few people took part, and the decision is stuck.

**Check who is counted.** Quorum is 50% of *active* WG Members. Someone who has not participated for 3 consecutive months is moved to emeritus status, and returns by demonstrating renewed participation.

**Check the list.** The Lead maintains the members list and the access list in https://github.com/modelcontextprotocol/access, along with the group's documentation. Each WG Member is responsible for keeping their name, organization and Discord name in the member list and for contributing in good faith.

**Rule out a different failure.** A vote with quorum still needs a simple majority for routine matters or 2/3 for scope changes. A Core Maintainer's comment does not settle it, since such feedback is advisory unless explicitly stated as binding. Record the votes with rationale.

**Fix.** Escalating blocked decisions with clear context is the Working Group Lead's job. The Lead writes down the decision, the options considered and the points of disagreement, and brings a clear ask to the Core Maintainer group. Escalations should receive a first response within 5 business days.

**Related Lead duties.** Leads proactively recruit and retain broad, representative membership across organizations and perspectives. A Working Group Lead also keeps the roadmap, asks one or more Core Maintainers for feedback on direction continuously, and gives quarterly status updates to the Community and Core Maintainer Group.